**How long to hold off after being turned away**

When `auth.claude.com` declines a Linked billing refresh without revoking anything, the minimum pause is whatever the `retry-after` header states. In the Claude Platform OAuth beta this applies to `429` responses and to `503` refusals. A `429` can come without the header, in which case you back off before resending. For a `503`, inspect both header and body: only `retry-after` combined with a top-level `"type": "error"` qualifies. With just one of them, or neither, the refresh might have worked, so follow the rule for other `5xx` responses.